Over a weekend migration, the team running a museum audio-guide builder turned off its notification endpoint. On Monday a developer wonders whether the stored customer approvals still match reality.

They might not. The product offers Enterprise Frontier Safeguards (EFS) on Claude Platform, and some changes send no `user_profile.program_status_updated` webhook event:

- A change made before the endpoint is registered or while it's disabled
- A change whose last delivery retry fails
- A move to `pending` because the platform marked a customer
- A decline of a user profile without EFS approval
- A user profile's deletion

The first case describes the weekend. A scheduled check catches these gaps: it retrieves each customer's user profile with `GET /v1/user_profiles/{id}` and reads `programs.efs`. The job can't use a list call, which returns that field as `null`, or select customers by `updated_at`, which a status change doesn't always update.